**Why a Claude Code hook's JSON may have no effect**

Suppose a Claude Code hook prints a valid JSON object and exits 0, yet Claude Code acts as if the fields weren't there. One cause is stray output next to the object, for example a greeting echoed by the shell profile when the shell starts. In hooks that aren't `async`, such text prevents Claude Code from treating the output as JSON. Find and silence whatever prints it, because the rule for JSON output is that only the object goes to stdout.